**Giving the agent its policy guide**

When openshell-policy, the Claude Managed Agents reference in claude-quickstarts, ran on NVIDIA OpenShell 0.1.2's docker driver, the agent located `policy.local` yet would not guess at its API. The guide was missing from the workload container, because the supervisor writes `/etc/openshell/skills/policy_advisor.md` to its own root filesystem only. The fix was to ship the 0.1.2 guide inside the sandbox image. Whenever OpenShell is updated, refresh the copy kept in `sandbox/openshell-skills/`.